**A `404` from the Claude Code managed settings configuration endpoint**

A `404` response from `GET /v1/organizations/claude_code/managed_settings/configuration` in the Claude API can come from either of two conditions. The organization making the call may not be enabled for the beta of the Claude Code Managed Settings API, which is restricted to Claude Enterprise organizations. Or the request may lack the beta header that is mandatory on every call to this endpoint. That header is `anthropic-beta: ce-claude-code-managed-settings-2026-10-06`.